**Q: When we supply certificates ourselves for an MCP tunnel in Claude Enterprise, is the upload step effectively the validation step?**

It isn't. The certificate requirements apply whenever you bring your own certificates, and Anthropic accepting the upload of your certificate authority (CA) doesn't confirm that the CA satisfies every one of them. An intermediate CA shows the gap: it goes through without an error, yet each request fails when the tunnel has no other CA. Compare your CA against the full list of requirements (file, type, use, validity, signature, key and extensions), and also check any server certificate that you issue from that CA.